**I'm new to using Harvey inside Claude, and I don't want to guess at project names. Am I right that there's a way to see what I have access to first?**

Yes. The Harvey MCP server, which connects Harvey's legal intelligence to Claude, includes two discovery tools for this purpose. List Vault Projects shows the Vault projects that are available, and List Knowledge Sources shows the available knowledge sources. Harvey's Claude marketplace listing describes the aim of these tools as making sure "you always know what is available for access." After checking the lists, you can put a question to one of them with Ask Harvey About Vault Project or Ask Harvey With Knowledge Source.